**Q: If I hand Claude.ai a group paper and ask for a deck and notes, what do I get back?**

The example output in Claude Academy's "Turn research into presentations" use case shows two deliverables. The first is a Canva presentation, generated with the Canva connector connected, whose slides are organized around the themes and patterns found in the data. Claude offers it as three design options to choose from. The second is a speaking script in DOCX format that distributes the content logically across the presenters, with each person's insights setting up the next speaker. You open the script in Word to personalize the language, add your own examples and practice your delivery. Both files are starting points meant for your refinement.